**Ask an engineer: "My stored history keeps growing. Is compaction doing anything?"**

*Question.* I run a long coding chat on `claude-opus-5-6` with the Python SDK. Every turn goes through `client.beta.messages.create` with `betas=["compact-2026-01-12"]` and the edit `{"type": "compact_20260112", "trigger": {"type": "input_tokens", "value": 100000}}` inside `context_management["edits"]`. My `messages` list never gets shorter. How do I tell whether threshold compaction has had an effect?

*Answer.* A growing list is normal when a chat continues from the summary alone, because the loop only appends. First confirm what it appends. The line should be `messages.append({"role": "assistant", "content": response.content})`. Saving the full content preserves the `compaction` block, which is where this beta feature puts its summary of older context.

Next, measure the list with the token counting endpoint:

```python
count_response = client.beta.messages.count_tokens(
    betas=["compact-2026-01-12"],
    model="claude-opus-5-6",
    messages=messages,
    context_management={"edits": [{"type": "compact_20260112"}]},
)
print(count_response.input_tokens)
print(count_response.context_management.original_input_tokens)
```

The first number is the current count and the second is the original count. Set side by side, they show the effect of the compactions that have already happened.

One limit applies to this check. `/v1/messages/count_tokens` works with the `compaction` blocks it finds in your prompt and writes none of its own. Sending it a history above 100,000 input tokens does not produce a summary. New compactions happen in your ordinary message requests, when the trigger is reached there.